Two similar strings appear in a Claude Messages API request that has older context summarized automatically, and they are easy to mix up. One has an underscore and an undivided date, and it names the edit type. The other is hyphenated and enables the beta. Both show up in this Python request:

```python
response = client.beta.messages.create(
    betas=["compact-2026-01-12"],
    model="claude-opus-5-6",
    max_tokens=16000,
    messages=messages,
    context_management={"edits": [{"type": "compact_20260112"}]},
)
```

The feature is threshold compaction, which is in beta. Its edit type is `compact_20260112`, and the header it requires is `compact-2026-01-12`.